# Worked example: a parts-price checker for a bicycle shop

A bicycle shop in Lisbon wants an agent that checks three supplier websites for component prices and remembers what it saw last time. The developer builds it on Claude Managed Agents (beta), where an agent is a stored configuration and each run is a session.

**Choosing web settings.** Everything about the `web_search` and `web_fetch` tools goes on the toolset `configs` entry:

| Need | Field |
|---|---|
| Both tools switched on | `enabled` |
| Reach only the three suppliers | `allowed_domains` |
| Search results relevant to Lisbon | `user_location` |
| Limit on long catalog pages | `max_content_tokens` |

Had the shop wanted the open web minus a few unreliable marketplaces, `blocked_domains` would have been the field to use.

**A second list to check.** The developer runs sessions in an environment with `limited` networking. In that mode the environment's `allowed_hosts` governs `web_search` and `web_fetch` too. A supplier that appears in `allowed_domains` therefore needs to be permitted by `allowed_hosts` as well, so the developer adds all three hosts there.

**Remembering last week's prices.** Comparing prices over time calls for memory that outlives a session. The developer creates a memory store and attaches it to every session by way of the `memory_store` session resource. Memory stores offer preconditions, versions and redaction.

**Headers.** The SDK adds beta headers on its own: `agent-memory-2026-07-22` on `client.beta.memory_stores.*` calls and `managed-agents-2026-04-01` on session calls. Attaching the store counts as a session call, so it uses the latter.